**The date-valued header in a role update request**

A sample curl request that changes a service account's workspace role through the Claude API carries a header with the value `2026-10-21`, next to the `Content-Type` and `Authorization` headers. That header is `anthropic-version`. For the Update Service Account Workspace Member endpoint it takes a string and is marked optional, so a request is not required to include it. When sent as in the sample, the header line is `anthropic-version: 2026-10-21`.